**When a self-paced `/loop` stops by itself**

A self-paced `/loop` in Claude Code ends if one of its turns finishes and doesn't reschedule. Before version 2.1.319, released on November 6, 2026, Claude Code scheduled a fallback wakeup in that case, and the release dropped it. Users who relied on the fallback wakeup can restore it with an environment variable, `CLAUDE_CODE_LOOP_KEEPALIVE`, set to `1`.